`/etc/cma-server/ca.pem` is where a Docker Compose install of self-hosted Claude Managed Agents mounts a private certificate authority's certificate, when `.env` lacks `SSL_CERT_FILE`. (If it's set, add the certificate to the file it names.) Place `ca.pem` beside `docker-compose.yml`, uncomment the mount, copy it into the `cma-server` service's own `volumes:` list if one exists, and set `SSL_CERT_FILE=/etc/cma-server/ca.pem` in `.env`. Make the file readable, then recreate the container:

```bash
chmod go+r ca.pem
docker compose up -d --force-recreate cma-server
```

Use a terminal with no `ANTHROPIC_`, `CMA_`, `SSL_CERT_`, or proxy variables set, and the same `COMPOSE_FILE` value or `-f` options that started the stack.